To avoid maintaining a model table by hand, the author of an open-source note-taking copilot reads `capabilities.compaction` from Claude's Models API, with the beta header, and turns on "keep reasoning after summarizing" wherever compaction is reported.

The field answers a narrower question. It reports on-demand compaction (beta `compact-2026-09-04`) itself. It does not report the append-only form in which `thinking` blocks in the kept turns remain valid under preserved thinking, so the flag cannot be derived from it.

The models and platforms for that form are named in the Availability section of `https://platform.claude.com/docs/en/build-with-claude/compaction-thinking-blocks`. The copilot's table should come from there, keyed by platform and model together, because the models differ by platform. Any pair that is not listed counts as unavailable; Claude Fable 5.2 on Amazon Bedrock is one example.